# Decision guide: let the Claude Desktop `.deb` register Anthropic's apt repository, or not?

Installing the Claude desktop app on Linux (beta, for Debian-based distributions) from a downloaded `.deb` file involves one choice that must be made before installation. It matters because the app has no self-update on Linux.

**Option A: accept the default.** The package installs Anthropic's signing key at `/usr/share/keyrings/claude-desktop-archive-keyring.asc` and adds Anthropic's apt repository to your system. New versions then arrive like those of any other package:

```bash
sudo apt update && sudo apt upgrade
```

The graphical software updater of your distribution finds them as well. Pick this option if you want updates without tracking them yourself.

**Option B: turn registration off.** Before you install, create `/etc/default/claude-desktop` containing this line:

```
CLAUDE_DESKTOP_ADD_REPO="false"
```

The cost is that apt has no repository to deliver new versions from. Each update means running the `.deb` download command again and reinstalling. The decision is reversible, because you can register the repository later.

**What the choice means at removal.** Uninstalling starts the same way in both cases:

```bash
sudo apt remove claude-desktop
```

That command takes away the repository entry and the signing key that the package registered. A repository entry that you added yourself, for instance after starting with Option B and registering the repository by hand afterward, needs a separate step:

```bash
sudo rm /etc/apt/sources.list.d/claude-desktop.list
```

| | Option A | Option B |
|---|---|---|
| Setup before install | None | Create `/etc/default/claude-desktop` |
| Repository registered by the package | Yes | No |
| How updates arrive | Regular package updates | Download again and reinstall |